A computer science student has an Anthropic API key saved in an environment variable and an agent session he wants to follow live. He is unsure where the key belongs in his request: the URL, a request body or a header.

It belongs in a header. In the Claude API example for the Stream Events endpoint of Claude Managed Agents (beta), the key is passed as a bearer token, meaning the word `Bearer` followed by the key in the `Authorization` header:

```bash
curl https://api.anthropic.com/v1/sessions/$SESSION_ID/events/stream \
    -H 'anthropic-version: 2026-10-21' \
    -H 'anthropic-beta: managed-agents-2026-04-01' \
    -H "Authorization: Bearer $ANTHROPIC_API_KEY"
```

That header sits in double quotes so the shell substitutes his key for `$ANTHROPIC_API_KEY`. The pattern applies to the Claude API. The Claude Platform on AWS example signs requests with SigV4, and the Google Cloud example sends a Google Cloud access token.